A log entry that briefly has no matching event on the Compliance API Activity Feed does not signal a discrepancy in Access Transparency. Anthropic appends an event to the log before the feed serves it, which can leave a short gap. The ordering reveals nothing ahead of time, since an event is appended only once it is eligible for serving. The feed itself shows events within 2 business days of the access. The record written first is the Access Transparency transparency log, a beta, append-only and signed history of those events.